**I know `after_id` from Message Batches. Do I page through Managed Agents sessions the same way?**

No, the Claude API has two cursor schemes, and sessions use the other one.

| | Request | Response |
|---|---|---|
| Most Managed Agents (beta) list endpoints | `page` | `next_page` (`null` at the end) |
| Message Batches, Models, several Admin API endpoints | `after_id` / `before_id` | `has_more` / `first_id` / `last_id` |

For `GET /v1/sessions`, take the opaque `next_page` cursor from one response and send it as the `page` query parameter of the next request. Your batch code can keep `after_id`. One field blurs the line: some `page`-scheme endpoints also return `has_more`, so confirm the exact fields on each endpoint's reference page.